The condense_part prompt of Anthropic's Clinical Trial Forecast skill, a template for shortening one part of a forecast report to a word ceiling, names four faults that get a condensed output rejected. The output is rejected if it is not shorter, if it cuts too much, if it drops more than half the figures, or if it does not start with a heading. After a rejection the part keeps its current length. An output that remains over the ceiling is handled differently: it gets another round of condensing, up to three.